# Decision Guide: Fixing AADSTS9010010 on a Claude Desktop Managed MCP Server

At sign-in to a managed MCP server, Claude Desktop sends an OAuth `resource` parameter. Microsoft Entra ID returns error `AADSTS9010010` when it rejects that parameter. Three questions lead to the fix.

**Is it one of Microsoft's own servers?** For `api.fabric.microsoft.com`, `mcp.management.azure.com`, and `mcp.dev.azure.com` with your organization's path, Claude Desktop 20.24353.0 or later drops the parameter by itself when **Omit resource parameter** is unset and the entry meets that setting's requirements. Avoid **Off** (`false`): the parameter is then sent and Entra ID refuses the sign-in.

**Can you edit the API's app registration?** With that permission, you can add the URL that Claude Desktop sends to the API's Application ID URIs. The URL is the `resource` field of the server's protected-resource metadata, with a trailing slash added if the field is only an origin. Entra ID accepts no URI ending in a slash, so such a URL can't be registered. When the URL's domain isn't verified by your tenant, registration moves every app that uses the API to v2.0 tokens, unless you take one of the documented alternatives. Entra ID also keeps refusing a token if a requested API scope belongs to a different app registration.

**Should Entra ID stay unchanged?** Set **Omit resource parameter** to **On**, or `oauth.omitResource` to `true` in an MDM or bootstrap configuration. Use it only when the identity provider rejects `resource`. The token is then for the API that **Scope** names, and Claude Desktop doesn't check that the scope belongs to this server. A scope of another API can produce a token for that API, which Claude Desktop sends to this server.